A directory qualifies as a skill that a Model Context Protocol (MCP) server can serve only if it conforms to the Agent Skills specification. In practice, its root has to hold a file that opens with YAML frontmatter, and that frontmatter has to include at least `name` and `description`. Whatever `name` holds becomes the skill name. The required root file is `SKILL.md`, and these MUST-level rules appear in SEP-2640, the Skills Extension proposal created on 2026-04-23 and now Final.